Priority Tier input capacity, the committed input tokens per minute of a legacy Claude API commitment (no longer sold), is consumed at a different rate for each token type:

- Cache read: 0.1 tokens per token
- Cache write, 5-minute TTL (time to live): 1.25 tokens per token
- Cache write, 1-hour TTL: 2.00 tokens per token
- Other input: 1 token per token, or 1.1 with `inference_geo: "us"` on Claude 4.6 and later models

These burndown rates reflect the relative pricing of token types. The actual price of a cache read differs by model, so 0.1 is a capacity figure.